A dashboard that displays past plugin releases and a job that ships new ones need different permissions in the Claude Enterprise Plugins API, even though they address the same URL. The dashboard only reads history, which it does with `GET /v1/organizations/plugins/{plugin_id}/versions` and an Enterprise Admin API key holding `read:plugins`. The shipping job uploads files and receives the new version object back, so it sends `POST` to that path with a key that has `write:plugins`.